**Test plan: a Python job that inventories Claude Enterprise custom roles**

The job under test reads roles and their permissions through the Admin API with the Python SDK, using a key with the `read:members` scope:

```python
import anthropic

client = anthropic.Anthropic()
for role in client.beta.organization.rbac_roles.list(limit=20):
    permissions = client.beta.organization.rbac_roles.permissions.list(
        role.id, limit=20
    )
    print(role.id, role.display_name, [p.action for p in permissions])
```

Those calls correspond to `GET /v1/organizations/rbac_roles` and `GET /v1/organizations/rbac_roles/{rbac_role_id}/permissions`. A spot check of one role uses `client.beta.organization.rbac_roles.retrieve(role_id)`, which is `GET /v1/organizations/rbac_roles/{rbac_role_id}`.

**Case 1: renamed role.** The fixture returns the same `id` on two runs with different `display_name` values. The inventory must show one role. Anthropic might rename the roles it provisions, so records are keyed on `id`.

**Case 2: label mismatch.** An Anthropic-provisioned role has a `display_name` unlike its label in claude.ai. The job must not flag an error, as the two can differ.

**Case 3: short page.** With `limit` at 20, the fixture's `data` holds 12 rows and `has_more` is `true`. The inventory must include the later rows. Rows for features not enabled for the organization are omitted, so row count says nothing about the end. Role and permission list responses both carry `data`, `has_more` and `next_page`.

**Case 4: blanket row.** The fixture holds an `organization` row with `capability_access_all_ga` and one connector tool row. A summary of "two permissions" fails, because the blanket row is unexpanded and stands for every stable product feature. A `capability_access_all` variant of the fixture must report every product feature. Neither summary may credit the blanket row with model access, `permission_`-prefixed permissions or `inference_hooks_inspection`.